`client.beta.agents`, `client.beta.sessions` and `client.beta.memory_stores` are the Python SDK's three Claude Managed Agents resources on Amazon Bedrock (beta). They cover agents, sessions and memory stores. TypeScript uses the same names for the first two and spells the third `client.beta.memoryStores`. Use these names on Bedrock even where other Claude Managed Agents guides show different ones.